`sdk_host.action` is the attribute that names the simulator action on Claude Code's `claude_code.host.mobile_simulator.action` OpenTelemetry event, which needs v2.1.213 or later and covers Claude Desktop's built-in iOS Simulator tools. A typical value is `"tap"`. Some invalid calls, such as one that names two devices, get `"unknown"`. Not every value reflects a request from Claude: Claude Desktop can also record `"attach"` when it connects to a simulator for a `launch` call that needs the user's approval.